**Q: I'm new to MCP tasks. My client polled one and got back `input_required`. Is it stuck? What am I supposed to do?**

The task is waiting for your client. In SEP-2663, the Model Context Protocol Tasks Extension proposal (created 2026-04-27, Final), `input_required` means the server needs input from the client before the task can proceed.

The `tasks/get` response, which is what your polling call returns, lists the outstanding requests in a field named `inputRequests`. Your client MUST inspect that field. It SHOULD then supply its answers in the `inputResponses` field of subsequent `tasks/update` requests. Reading and answering therefore use different methods: `tasks/get` shows what the server needs, and `tasks/update` delivers it. These rules reflect the proposal as accepted; the current MCP specification is authoritative for later changes.